Fork operations are side computations, such as summarization, compaction or sub-agents, that often run as a separate Claude API call alongside a parent conversation. A fork misses the parent's prompt cache entirely if it rebuilds `system`, `tools` or `model` with any difference. Copy those three from the parent verbatim, then append the fork-specific content at the end so the shared prefix still matches.